Three teams at an accounting software company are about to share a freshly created organization for their own work with Claude, each in its own workspace. The company already runs with inference limited to the United States, and one engineer takes it for granted that the new workspaces behave the same way.

That assumption needs checking. The setting is called US-only inference, and the new organization is the company's internal organization, the one for staff use that it created in the Verification Portal to get Enterprise Frontier Safeguards (EFS), which is in beta. A company that uses US-only inference should confirm that each workspace in this organization has the setting, and it should do so before sending requests. For this company, that means looking at all three workspaces one by one, including the new workspace where EFS is set up, before any team sends its first prompt.